**Where `bash` sits in the pull request workflow**

`bash`, one of the prebuilt tools in `agent_toolset_20260401`, handles the middle step when a Claude Managed Agents agent prepares a pull request. The full order is:

1. Edit files inside the `github_repository` mount, which gives the agent the repo on disk.
2. Push the branch with `bash`.
3. Open the PR with `create_pull_request`, a tool of the GitHub MCP server.

The third step depends on the agent declaring that MCP server, as the mount alone is filesystem-only.